**We planned to watch costs for a week and set limits afterwards. Does that work per session?** Our .NET team is piloting Claude Managed Agents. The idea was to start long sessions uncapped and tighten them once we saw the spend.

That plan fails for any session already created, because a Managed Agents session can't receive a budget after creation. Decide on the spending cap first and pass it as the `Budget` property of `client.Beta.Sessions.Create`, the beta C# method that starts a session:

```csharp
var session = await client.Beta.Sessions.Create(new()
{
    Agent = agent.ID,
    EnvironmentID = environment.ID,
    Budget = new() { MaxListCost = new() { Amount = "2500", Currency = "USD" } },
});
```

`Amount` counts cents, so this session is capped at $25.00. What you learn from the pilot can shape the budgets of the sessions you create next.